Daniel, a product manager, has written five agents for one plugin: one reviews specs, one drafts launch copy, one validates form inputs, one looks for security problems and one handles success-oriented tasks. Each needs a `color` in its frontmatter, and he would rather not pick at random.

The color guidelines for agents in the create-cowork-plugin component schemas, part of Anthropic's anthropics/knowledge-work-plugins repository, match colors to kinds of work. Blue or cyan is for analysis and review. Green is for success-oriented tasks. Yellow marks caution and validation, red marks critical and security work, and magenta marks creative work and generation.

Following them, Daniel gives the spec reviewer `color: blue`, the copy drafter `color: magenta`, the input validator `color: yellow`, the security agent `color: red` and the last agent `color: green`.